**Writing error handling for plugin creation. How do 400, 403, 404 and 413 differ?**

For `POST /v1/organizations/plugins` in the Plugins API, available to Claude Enterprise organizations, these causes map to these statuses:

- `400` is returned when the upload breaks the upload requirements.
- `413` is returned when the request body is larger than 200 MB.
- `403` is returned when `marketplace_id` points to a member's personal marketplace.
- `404` is returned when `marketplace_id` is not a marketplace of your organization.

To fix the `404`, look up the correct ID with the list marketplaces endpoint, `GET /v1/organizations/plugin_marketplaces`. A `400` can also come from the target marketplace itself, when it is synchronized from Git or already holds 1,000 plugins.